**The `context_management` body field**

`context_management` is the request body field that Claude Code pairs with its context management beta header. When an LLM gateway breaks that pair, the result is a `400` reading `Extra inputs are not permitted`, which is common where a gateway takes Anthropic-format requests and forwards them to Amazon Bedrock. Forwarding both parts fixes it, and so does this setting:

```bash
export CLAUDE_CODE_DISABLE_EXPERIMENTAL_BETAS=1
```

Claude Code v2.1.304 or later also retries on its own without the pair.